Thinking off is the steepest latency trade on the Claude API for a workload where thinking makes up most of the output: the model does no thinking at all. Lowering effort is the milder lever, and it can be applied per message where turns differ. Both are direct capability trades, exchanging capability for a shorter wait. After either change, check two measurements separately: the typical wait and the slow tail, meaning the slowest tasks.